Async tools in Claude Managed Agents let the agent keep working, and keep answering messages, while its tool calls run. An approval that is still pending holds only the call it belongs to. Turning async tools on is the general recommendation when configuring an agent, with the caveat that they can add cost. A developer can turn them off.